Intuit Developer is a plugin listed in the Claude marketplace. Its purpose is building QuickBooks integrations with the Intuit Developer Platform. According to its listing, the plugin covers four areas of that work: workspace and app setup, sandbox management, browser OAuth, and the generation of verified QuickBooks API calls through the Intuit Developer Platform.